**Q: Can I call Claude Code from a shell script without it opening the interactive interface?**

Yes. Add the `-p` flag and Claude Code runs non-interactively: it handles your prompt a single time, prints the result, and that is the whole run.

```bash
claude -p "summarize what this project's test suite covers"
```

That one-shot behavior suits CI hooks, pre-commit checks, and piping into other tools. Authentication comes either from the session you're already logged in with or from the `ANTHROPIC_API_KEY` environment variable.

Expect some differences from an interactive session. Approvals you gave interactively don't carry over, and MCP servers (connectors to external tools) that need OAuth have no way to prompt you. For CI runs, API-key auth is the preferred option.